**Why a Claude Console key fails with Claude Platform on AWS**

Someone who enters a Claude Console key into Claude Desktop on 3P with the inference provider set to Claude Platform on AWS is using the wrong kind of key, since those keys don't work with that provider. Permissions matter too: the key's IAM principal must hold `aws-external-anthropic:CallWithBearerToken` together with the permissions listed under IAM policies for Claude Platform on AWS. The correct key comes from the AWS Console, on the page **Claude Platform on AWS > API keys**.